**I'm saving pinned MCP tool definitions to a config file. Which fields does each one need to hold?**

Three: `name`, `description` and `input_schema`. In the MCP connector of the Claude Messages API, pinned definitions go in the `tools` array of an `mcp_toolset`, which requires the `mcp-client-2026-09-15` or `mcp-client-2026-11-21` beta header. Write `name` exactly as the MCP server lists it, without the server name. The toolset's `mcp_server_name` already identifies the server. For a server named `example-mcp`, one entry looks like this:

```json
{
  "name": "echo",
  "description": "Returns the text it receives.",
  "input_schema": {
    "type": "object",
    "properties": { "text": { "type": "string" } },
    "required": ["text"]
  }
}
```

The entries in an `mcp_tool_listing` response block carry the same three fields, so you can save those.